**We kept our OpenAI SDK code when we moved to Claude. Presumably we rewrite it on the Anthropic SDK before we can get OpenTelemetry traces?**

A rewrite isn't necessary for that. Use OpenTelemetry API tracing, which covers any client that calls Claude, and the OpenAI SDK is explicitly one of them. The other option, SDK tracing, covers only clients built on the Anthropic SDK, so it won't record your OpenAI SDK calls or traffic from any other client.

Check two conditions before you plan around API tracing. Setting it up requires the Admin permission, and it's supported on the Claude API, Claude Platform on AWS, and Claude Models on Google Cloud (Anthropic managed).